Opting in an AWS account to zero data retention (ZDR) for end customers, the customers your company serves, on Amazon Bedrock comes after several prerequisites. You check eligibility, mark each eligible end customer, and move all ineligible traffic out of the account. Anthropic must also have approved the AWS account; that approval is about the account and not about your end customers. It can take a few minutes after the terms are accepted. Contact your Anthropic account team if it takes more than an hour.